Mentioning a task in ordinary conversation with Claude is how a user gets it onto a list in one Claude marketplace plugin. Claude then follows its status, triages stale entries, and keeps things synced with external tools. The underlying record is a markdown task list that Claude can read, write, and execute against, and the plugin managing it is Productivity.